The production checklist for the Claude API's Python orchestration mode example has three typical items, and each targets a different part of the code:

- **Sandboxed orchestration scripts** go beyond the flat list of subtask strings by running a short model-written program in an isolated interpreter.
- **Durable journaling** replaces the local JSON file with a store that survives restarts and concurrent writers across machines.
- **Budget enforcement** widens subagent counting from one Workflow call to the entire session, with a hard cap.